**Q: Need one more host allowed in a Claude Tag Bundle, but it's full ("the bundle holds as many Bundle Domains as it can"). Any option besides deleting something?**

There is one: put the host into an entry that already exists. That message belongs to `domain_limit_exceeded`, status `400`, which the Claude Tag API (beta, Claude Enterprise organizations only) returns when the Bundle is at its limit for domain entries, called "Bundle Domains" in error text.

Look for an existing entry whose action, ports, methods, and paths are the ones that you want for the new host, and add the host to it. If no entry fits on all four, delete an entry first and then create the new one.